**Amazon Bedrock and Google managed: caller-bound credit tokens**

Amazon Bedrock and Claude Models on Google Cloud (Google managed) bind a fallback credit token to the caller identity; they have no workspaces. Fallback credit (beta) lets a refused Claude request be retried on another model without paying to cache the conversation twice. On these two platforms the token redeems only with the unchanged request, and only on the platform that issued it. Microsoft Foundry works differently and follows the Claude API, tying the token to the organization and workspace.